**Comparison: two shapes of formatting call in Zoom Meeting SDK chat**

`IChatMsgInfoBuilder` is the interface that assembles an outgoing chat message in the Zoom Windows Meeting SDK. As documented in the Windows chat example of the partner-built Zoom plugin (in Anthropic's knowledge-work-plugins repository), its formatting methods come in two shapes. Some need only a range of text. Others take an attributes argument first and the range after it.

List and quote formatting belongs to the range-only group.

| Method | Effect |
|---|---|
| `SetBulletedList(start, end)` | Bulleted list style |
| `SetNumberedList(start, end)` | Numbered list style |
| `SetQuotePosition(start, end)` | Quote style |

Five methods put an attributes type ahead of the range.

| Method | Effect |
|---|---|
| `SetParagraph(ParagraphAttrs, start, end)` | Paragraph style (H1, H2, H3) |
| `SetFontSize(FontSizeAttrs, start, end)` | Font size |
| `SetFontColor(FontColorAttrs, start, end)` | Font color |
| `SetBackgroundColor(BackgroundColorAttrs, start, end)` | Background color |
| `SetInsertLink(InsertLinkAttrs, start, end)` | Hyperlink |

A heading and a list therefore call for different shapes. An H2 heading goes through `SetParagraph` with a `ParagraphAttrs` argument, whereas a numbered list needs nothing beyond its start and end.

Both groups interpret the range identically. The first character of the message is position 0, and positions are measured in characters and not in bytes.

The same reset methods stand behind both groups. `ClearStyles()` removes all styles, and `Clear()` goes further by clearing all properties, which is the call the example asks for between messages when a builder is reused.